An open source maintainer lets a sandboxed script reach GitHub so that it can fetch dependencies. He assumes that a list with one permitted site leaves the script no way to send data out.

The Anthropic Sandbox Runtime (srt) README warns otherwise: even with domain allowlists, exfiltration vectors (routes for getting data out) may exist. Its example matches his setup, since allowing `github.com` lets a process push to any repository. srt's network filtering restricts which domains a process connects to and does not otherwise inspect the traffic.

According to the README, a custom MITM (man-in-the-middle) proxy with proper certificate setup can inspect and filter specific API calls to prevent this. It also notes that custom proxy configuration is not yet supported in the new configuration format and will be added in a future release.